A pivot table at a catering marketplace groups Claude cost by a text label that the legacy cost report supplied through `group_by[]=description`. The developer porting the feed to the Usage and Cost Analytics API (beta) can't find that label anywhere.

It no longer exists, either as a grouping option or as a `description` string. Seven structured dimensions replace it, and one request can hold all of them. In Python:

```python
client = anthropic.Anthropic()

rows = client.beta.organization.analytics.cost.list(
    starting_at="2026-09-01T00:00:00Z",
    ending_at="2026-10-01T00:00:00Z",
    group_by=["model", "cost_type", "token_type", "context_window",
              "service_tier", "inference_geo", "speed"],
)

for row in rows:
    print(row.group.model, row.group.cost_type, row.cost.amount)
```

Seven fit despite the five-dimension limit because `cost_type` and `token_type`, which exist only on the cost endpoint, don't count toward it. The pivot table can use any subset as separate columns. Each `amount` is in cents.